**Status overview: what was in use, in testing, and planned for Claude at Prosper Global**

Prosper Global is a global humanitarian organization. At the time of the Claude customer story about it, its uses of Claude stood at different stages.

**Already in use.** A market dataset analysis for Prosper Global's Sudan research had dropped from about a week to a day and a half with Claude, and the script that processed the dataset was in production. Emily Joy, a director on the corporate partnerships team, said that staff without developer skills "are now able to run reports and get those questions answered that they would not have been able to self-serve before."

**Still in testing.** The Community Accountability Reporting Mechanism (CARM), which collects feedback from the communities Prosper Global serves, was piloting Claude and checking results case by case. The team was working toward a shared Claude Project holding the CARM grading guidance and standard prompts.

**Planned next.** Prosper Global intended to move CARM from testing into a real rollout by taking the shared Claude Project to feedback staff in more countries.

**Being built underneath.** Nayid Orozco, AI Solutions and Delivery Manager, said the organization was building an AI adoption and governance framework so that expansion "stays deliberate and responsible rather than ad hoc." He identified the move of heavier production work onto the Claude API as the step that makes such scale "realistic rather than theoretical."